MAIA is a geospatial research engine listed in the Claude marketplace on claude.com. It handles questions about places in the United States, and those questions can come from any field. Its listing describes it with the line "get answers from the physical world, built as map and table datasets," meaning that MAIA delivers a result as a dataset with both a map and a table. Users can add MAIA to Claude from the marketplace listing.